Some reports in a competitor research dashboard arrive unfinished. The dashboard calls the Claude API with the `web_search` tool enabled, and it displays every response as final. Broad questions that need many searches sometimes show no conclusion.

The field to check is `stop_reason`. `web_search` is a server-executed tool: Anthropic runs it in an internal loop where Claude searches, reads and searches again. That loop has an iteration limit. When Claude is still iterating at the cap, the response comes back with `stop_reason: "pause_turn"` instead of `"end_turn"`.

A paused turn means the work isn't complete, so the dashboard should not present it as a finished report. It should branch on the value: on `"pause_turn"`, it re-sends the conversation with the paused response included, and Claude continues where it left off.